**Automatic caching is supposed to pick the breakpoint for me, so surely it's the safest option for pre-warming the Claude prompt cache?**

For pre-warming it's the wrong option. Automatic caching, which you enable with a top-level `cache_control` field on a Messages API request, places the breakpoint on the last block. In a pre-warm request (`max_tokens: 0`, sent before real traffic), the last block is the throwaway placeholder user message. The entry ends up keyed to that placeholder, and the follow-up request, which carries a real user message, won't hit it.

Use an explicit breakpoint by attaching `cache_control` to a content block that both requests share, such as a system prompt block:

```json
"system": [
  {
    "type": "text",
    "text": "You are an expert software engineer...",
    "cache_control": {"type": "ephemeral"}
  }
]
```